**Filling in a support matrix for my team. Preserved thinking: maturity level, models, platforms?**

Preserved thinking, which determines whether Claude can use thinking blocks sent back from earlier turns, has stable status.

Models: `claude-fable-5-2`, `claude-fable-5-1`, `claude-mythos-5-2`, `claude-mythos-5-1`, `claude-opus-5-6`, `claude-opus-5-5`, `claude-sonnet-5-6`, `claude-sonnet-5-5` and `claude-haiku-5-5`.

Platforms, all marked stable:

- Claude API
- Claude Platform on AWS
- Amazon Bedrock
- Amazon Bedrock (bedrock-runtime)
- Microsoft Foundry
- Claude Models on Google Cloud (Anthropic managed)
- Claude Models on Google Cloud (Google managed)

Give the two Bedrock entries and the two Google Cloud entries their own rows, since each is listed separately.